# How long a Claude Code mod's hooks may run

A mod is a Claude Code plugin whose hooks module, an ES module in JavaScript or TypeScript, exports `register(on, options)` and uses `on` to attach hooks to events. Claude Code times those hooks and skips any hook that exceeds a time limit.

**The hook's own work.** For one event, a hook gets 40 seconds of execution time on v2.1.339 or later and 10 seconds on earlier versions. A `prompt.edit` hook gets only 50 milliseconds. The clock leaves out time spent inside the hook's `next` argument and inside calls to the mods API (the `$` methods). The exception is `$.clock.sleep`, which counts.

**Waiting on the mods API.** Two events also cap the waiting. A `ui.render` hook may wait on mods API calls for 30 seconds per event. A `plugin.register` hook may wait for 10 seconds, not counting `$.ui.ask`. The `ui.render` cap and the `$.ui.ask` exemption both require v2.1.326 or later.

**`.catch` handlers.** A `.catch` handler has its own allowance: 15 seconds on v2.1.339 or later, and 1 second before that.

**Calls between mods.** When one mod adds a method in its `engine.create` hook and another mod calls it, the timeout is at least 10 seconds. Async generator methods are excluded. A call that times out rejects with a reason ending `did not answer within <n>ms`, where `<n>` is the limit.

**Shutdown.** The `session.end` hooks share a single allowance. Together they get as long as the SessionEnd hook budget, which is 1.5 seconds unless you change it. Counting starts when the `SessionEnd` hooks in your settings finish.